`~/.claude/settings.json` on your computer holds hooks and settings that Claude Desktop doesn't copy to the remote machine of an SSH session, where Claude Code runs remotely. To have them apply, copy them into the same file on the remote machine. Bring your hook scripts over as well, and update the script paths in your hooks. Then start a new session.